Wedding-planning agencies use a tool that drafts vendor emails through the Claude API. Its developer already logs the agency's name beside each call and now wants Anthropic's side to know which agency a request serves.

A user profile, Anthropic's record of one end customer, does this in three steps:

1. Call `POST /v1/user_profiles` once for the agency. The response contains an ID that begins with `uprof_`.
2. Save that ID on the agency's record in the tool's own database. The call isn't idempotent, so the stored ID should be reused and the call not repeated.
3. Send the ID as a header on every request made for that agency:

```
anthropic-user-profile-id: <the stored uprof_ ID>
```

The create call takes a Developer API key or a token with the `workspace:developer` scope, not an Admin API key. Requests sent without a profile aren't attributed to any agency.